**Q: Shadcn UI plugin shows "Verified." Anthropic built it?**

No. The Shadcn UI plugin in the Claude marketplace, a Model Context Protocol (MCP) server for shadcn/ui components, is made by Janardhan Pollle, who is named on the listing under "Made by." The "Verified" label is the plugin's developer tier, and it describes the developer's standing with Anthropic. The marketplace explains the term this way: "Verified plugins come from developers whose identity Anthropic has verified." For Shadcn UI, then, the label means that the plugin comes from a developer whose identity Anthropic has confirmed, while authorship belongs to Janardhan Pollle.